**Q: I've been writing prompts for a long time. Anthropic's Console prompt generator is just for beginners, right?**

No, it has two intended audiences. When Anthropic announced the prompt generator on May 20, 2024, it said the feature was designed to help users who are new to prompt engineering and also to save time for experienced prompt engineers. The tool takes a description of your goal and has Claude write a prompt template from it. Anthropic's advice for getting the best results applies at any level of experience: give the generator detailed information about your task and about the output formatting you want.